A tech lead is puzzled: sometimes Claude asks before showing another conversation beside hers, and sometimes the conversation simply opens. She is working from a local session in the Claude Desktop Code tab (v8.23656.0 or later), asking Claude to open other local or SSH sessions side by side in split view.

Normally an approval card comes first. The exceptions depend on where the other session came from and on the permission mode of her current session.

- Sessions started from the current one, such as suggested tasks, usually open with no card, unless the current session is in Plan.
- Other sessions usually open with no card when the current session is in Auto or Bypass permissions.

A card still shows in some cases. One example is her session in Auto while the other session is in Bypass permissions.